When a key has no organization of its own, every call it makes to Get Connector (`GET /v1/organizations/connectors/{connector_id}`) on the Claude API has to state which organization to read. It does so through the `organization_id` query parameter, which is otherwise optional and takes a UUID or an ID starting with `org_`. The endpoint sits in the Connectors API, a beta reserved for Claude Enterprise; organizations with HIPAA readiness enabled and Claude Platform (Claude Console) organizations cannot use it.